A colleague sends you a cURL command for the Claude Messages API that contains `-H "x-api-key: $ANTHROPIC_API_KEY"`, but you have no key because you signed in with `ant auth login`, using the Claude API's command-line tool. Leave `https://api.anthropic.com/v1/messages`, the JSON body, `content-type: application/json` and `anthropic-version: 2026-10-21` untouched. Replace only the key line, sending your sign-in's access token as a bearer token:

```bash
-H "Authorization: Bearer $(ant auth print-credentials --access-token)"
```